Code w/ Claude is Anthropic's developer conference. At its 2026 San Francisco edition, called Code w/ Claude 2026 San Francisco, three kinds of content were recorded: keynotes, demos, and conversations with the teams behind Claude. Anthropic describes these recordings as "ready to replay," meaning that they are available to watch after the event.